"Follows the collection's default" used to appear beside a dispatch plugin in a courier firm's console. The label vanished after someone pressed Save without altering the company-wide dropdown.

In the Plugins API for Claude Enterprise, an organization-owned plugin holds no organization-wide installation setting of its own while it inherits its marketplace's default. The Save button wrote the `organization` target. Even with a value equal to the default, that write turns `organization_installation_preference_inherited` to `false`, and the plugin stops following later changes to the default.

Removing the organization-wide setting restores inheritance and leaves group settings unaffected. In Python, with an Enterprise Admin API key holding `write:plugins`:

```python
client = anthropic.Anthropic()

client.organization.plugins.installation_settings.remove(
    "organization",
    plugin_id="plugin_01Hq3vX8kZcN2mB7pR4tY9wL",
)
```

The console should skip the write when an inheriting plugin's dropdown is untouched.